The NAIC Unfair Claims Settlement Practices Model Act, as adopted in each state, is the standard that all claims handling must meet in the sample Acme Insurance manual in Anthropic's claude-cookbooks repository. Acme is a fictional insurer. The manual's Section 8.1 summarizes five core obligations under the act: acknowledge claims promptly, investigate promptly and fairly, affirm or deny coverage within a reasonable time, offer fair settlement when liability is reasonably clear, and provide a written explanation for any denial that cites specific policy language.